**Q: I want a single summary view of our Zoom Video SDK usage. Does the Zoom plugin for Claude have an example I can start from?**

Yes. The partner-built Zoom plugin in the anthropics/knowledge-work-plugins repository has a guide titled Minutes Calculation for Billing, at `partner-built/zoom-plugin/skills/general/use-cases/minutes-calculation.md`. It includes a JavaScript function, `getUsageDashboard()`, that summarizes Video SDK usage in participant-minutes, the sum of each participant's session duration. A 30-minute session with 4 participants, for instance, counts as 120 participant-minutes.

The function returns an object with four parts. `currentMonth` holds this month's totals and estimated cost, `projection` holds the forecast for the full month, `previousMonth` holds last month's total and the change from it, and `topSessions` lists the ten sessions with the most participant-minutes.